**Resuming a Claude Code conversation after its terminal host died**

A background session whose terminal host process died still has its conversation saved, and it can pick up again on a new host process. Shell-command rows don't qualify; those need the command dispatched again. For a conversation session, open Claude Code's agent view, find the failed row showing `terminal host process died — press Enter to restart`, and press `Enter`.